**The assistant message that accompanies tool results on Claude Opus 5.6**

The assistant message sent back alongside tool results must match what Claude Opus 5.6 returned. That includes `thinking` blocks that look empty, which is how they arrive by default. Three kinds of change to thinking blocks cause a 400 error from the Messages API: editing them, changing their order, and dropping some of them. Store the message as received and echo that copy.